**New here: does `thinking.display` make Claude reason differently, or is it cosmetic?**

It only sets which text the thinking blocks in a Messages API response hold. What Claude generates, what you're billed, and the signature are all unaffected, and you can change the value between requests.

There are four values:

- `"summarized"`: no beta header
- `"omitted"`: no beta header
- `"updates"`: needs the beta header `thinking-display-updates-2026-08-18`
- `"titles"`: needs the beta header `thinking-display-titles-2026-12-01`

```json
{"thinking": {"type": "adaptive", "display": "summarized"}}
```

The field goes with the `"adaptive"` and `"enabled"` thinking types, and returns a 400 error with `"disabled"` or `"between_tools"`. To change how much work goes into the response, thinking included, adjust effort at `output_config.effort` instead.